**Locking yourself out of bypass mode in Claude Code**

You don't need an administrator to remove your own access to Claude Code's bypass mode. The setting that blocks it takes effect whichever settings scope contains it, so placing it in your personal settings is enough. Organizations typically deploy the same setting through managed settings, the administrator-controlled tier, as a matter of policy. In both cases the setting to use is `disableBypassPermissionsMode`.